# Questions and answers: which setting wins in Claude Desktop on 3P?

Several managed-configuration keys in Claude Desktop on 3P (third-party) give way to a user's choice or to a Claude Code setting.

**I set `defaultModelEffort`, yet one user starts at another effort level. Why?**
The key sets the starting effort for the default model, but a user's own effort choice for that model continues to apply. Turning on `alwaysStartWithDefaultModel` (both keys exist since version 2.110.0) removes that exception, so new conversations and tasks begin at the default model and effort. Users can change both after the start.

**Does the same hold in Code?**
Code has an extra layer. The environment variable `CLAUDE_CODE_EFFORT_LEVEL`, or `effortLevel` in Claude Code's settings, takes priority over `defaultModelEffort`.

**I put a new model first in `inferenceModels`. Whose choice wins?**
With `alwaysStartWithDefaultModel` off, the new first entry overwrites users' saved picks when they next open Claude, and they are free to pick again. There are three exceptions. An upgrade within one family, such as a newer Claude Sonnet, leaves picks of other families alone. A folder in Code keeps the model last selected in it. A pick can also remain if the two names differ in more than the model, such as in `eu.`. Until the first entry changes, users simply keep their last choice.

**Which prices does the Usage page estimate follow when Claude Code also has pricing configured?**
A `modelPricing` value in Claude Code's managed settings outranks all three desktop pricing keys: `inferenceModelPricingEnabled`, which shows the estimate, `inferenceModelPricingMultiplier`, which scales it, and `inferenceModelPricing`, which sets per-model rates. Check for `modelPricing` before adjusting any of them.